# Decision Guide: What Engineers Hand to AI and What They Keep

Anthropic's 2026 Agentic Coding Trends Report records how engineers describe dividing work between themselves and AI. The questions below organize that account.

**Is the task easily verifiable, well-defined or repetitive?** Engineers describe using AI for tasks of these kinds.

**Is it a high-level design decision, or does it need organizational context or "taste"?** Engineers say they keep this work for themselves.

**Is it the tactical work of writing, debugging or maintaining code?** The report's "evolution of abstraction" prediction has most of this work shifting to AI. Architecture, system design and strategic decisions about what to build are the higher-level work on which engineers are predicted to focus.

**Does it lie outside the engineer's specialty?** The report cites Anthropic research showing that engineers can work effectively across frontend, backend, databases and infrastructure, even where they may have lacked expertise before, because AI covers knowledge gaps while people provide oversight and direction. It reads this as engineers becoming more "full-stack" rather than being replaced.

**How does the division show up in the process?** The report lists four key differences between the traditional software development lifecycle and the agentic one. Where a human once coded everything, a human now guides and an agent executes. Documentation is generated inline, where it used to be an afterthought. Manual incident response gives way to agent-assisted remediation, and sequential handoffs give way to fluid agent flow.

As an illustration, a repetitive and well-specified code change matches what engineers report giving to AI, while a choice about what the team should build matches what they report keeping.